**The `preferences` store in Daily brief**

The `preferences` memory store of Anthropic's Daily brief quickstart holds `/preferences.md`, which the agent reads at the start of every run and cannot edit. `ant apply` creates the store but not the file, so the user has to supply it. The file says who the user is and lists channel IDs, repositories, the destination channel and a length cap.

```bash
cp preferences.example.md preferences.md
scripts/seed-preferences.sh preferences.md
```

A later edit takes effect on the next run, provided the changed file is seeded again.